**Worked example: the signature payload behind one Zoom join request**

This example traces a request through the Pattern 3 backend code in "Retrieve Meeting Details and Subscribe to Events", a guide in the partner-built Zoom plugin at anthropics/knowledge-work-plugins. That code produces a Zoom Meeting SDK signature, the JWT (JSON Web Token) with which a browser joins a meeting.

A frontend requests `/api/meetings/123456789/join`, which matches the route `GET /api/meetings/:meetingId/join`. The URL has no `role` query parameter, so the default of 0 applies. The endpoint fetches the meeting from the Zoom API and passes the meeting's `id` and the role to the signing function, which computes:

```javascript
const iat = Math.floor(Date.now() / 1000) - 30;
const exp = iat + 60 * 60 * 2; // 2 hours

const payload = {
  sdkKey: process.env.ZOOM_SDK_KEY,
  mn: String(meetingNumber).replace(/\D/g, ''),
  role: parseInt(role, 10), // 0 = participant, 1 = host
  iat,
  exp,
  tokenExp: exp
};
```

Suppose, for illustration, that the current Unix time is 1700000030 seconds and the returned `id` is 123456789.

- Subtracting 30 seconds gives an `iat` of 1700000000.
- Adding 2 hours, or 7200 seconds, to `iat` gives an `exp` of 1700007200.
- The field `tokenExp` copies `exp`, so it is also 1700007200.
- The meeting number has no non-digit characters to strip, so `mn` is the string `'123456789'`.
- The role is the integer 0, which means participant. A request with `role=1` in the query would yield 1, which means host.
- The environment variable `ZOOM_SDK_KEY` supplies `sdkKey`.

After signing, the endpoint replies with JSON containing `meetingNumber`, `password`, `signature`, `sdkKey` and `topic`.